# A conversation about where progress updates can be turned on

Priya had built a research agent with Managed Agents and wanted a status line. She asked Tomás how to enable progress updates, the short notes that Claude writes between tool calls for whoever is watching.

"You can't set that on a Managed Agent," Tomás said. "The switch is `thinking.display`, and an agent has no `thinking` field, so there's no display setting to change. It exists only on the Messages API. For your agent, follow progress with session events."

Priya also maintained a second agent, a tool loop on the Messages API that used Claude Sonnet 5.6. "What does that one need?"

"Two things on each request, because the display setting is in beta. Set `thinking.display` to `"updates"`, and send the beta header `thinking-display-updates-2026-08-18`. If you ever move to Amazon Bedrock (bedrock-runtime), the beta name goes in the `anthropic_beta` array of the request body."

"Will Claude Sonnet 5.6 write a note before every call?"

"It can skip some. Tell it in the system prompt when you want them, for example ahead of the first tool call and again at the end." He typed a sample for the Python SDK:

```python
system="Before each tool call, say what you found and what comes next."
```

Her last question concerned the data handling row in the team's feature inventory. Tomás told her what to enter: the feature is eligible for zero data retention, the applicable endpoint is `/v1/messages` with `thinking`, and restrictions apply to Covered Models.